**Q: `clear_thinking_20251015`: does `keep` have to be a number of turns?**

No. In the beta Claude Messages API, `clear_thinking_20251015` is a `context_management` edit whose optional `keep` field sets how many of the most recent assistant turns keep their thinking blocks; older turns have theirs removed. A `thinking_turns` object with a count is one form. The field also accepts the plain string `"all"` or the object `{"type": "all"}`. Each of these three edits is valid:

```json
{"type": "clear_thinking_20251015", "keep": {"type": "thinking_turns", "value": 2}}
```

```json
{"type": "clear_thinking_20251015", "keep": "all"}
```

```json
{"type": "clear_thinking_20251015", "keep": {"type": "all"}}
```

Place the one you choose in the `context_management.edits` array of your `POST /v1/messages` request.